**`dig TXT` check before `mcp-publisher login dns`**

`dig TXT` confirms that the MCPv1 proof record is published before a DNS login to the official MCP Registry (in preview):

```bash
dig TXT example.com +short
# Expect a record like:
# "v=MCPv1; k=ed25519; p=CmELkdW27Q+pySZRD1ezkXAG/SbeDhGWAjtuKKMKixg="
```

When the output has no MCPv1 record, review the record name and value at the DNS provider, correct them, and allow for DNS propagation and cached responses. Should `dig TXT _mcp-auth.example.com +short` show the proof record while the query above does not, the record sits at the wrong name.